**Managed sources in Claude Code: vocabulary and ranking**

Claude Code can find an organization's policy in four places. Remote settings have the highest priority; they arrive from claude.ai as server-managed settings or through a Claude apps gateway. Next come MDM or OS-level policies, stored in the macOS plist or the Windows HKLM registry key. Third are the managed settings files, where `managed-settings.json` and `managed-settings.d/*.json` are merged into one source. The HKCU registry holds the lowest rank.

The top three are called *admin sources*. HKCU is left out of that group because the user can write to it. A second term, *policy key*, covers every settings key except two control keys: `wslInheritsWindowsSettings` and `managedSourcesBehavior`. A source that contains only those two keys delivers no policy key.

One of the control keys, `managedSourcesBehavior`, matters when several sources reach the same machine, because it decides what Claude Code does with the others. Its default is `"first-wins"`, and its alternative is `"merge"`, which requires Claude Code v2.1.242 or later. Switching between them leaves the ranking unchanged.

HKCU carries extra conditions. It serves as a source on Windows. On WSL it becomes one only after the HKLM registry or the Windows managed settings file turns `wslInheritsWindowsSettings` on and the HKCU value sets that key as well. Even then, Claude Code selects HKCU only if two things hold: no admin document is present in a higher rank, and no parent settings supplied by a host provide a restrictive key.